**I set my own proxy in a settings file, yet my local Code session in Claude Desktop keeps using a different one. What's overriding me?**

Probably the environment that Claude Desktop launches the session with. When that environment already sets a proxy or TLS variable, Claude Code can ignore the value for that variable in any settings file. To make a local session use your own proxy or certificate value, add the variable to a saved local environment in Desktop.

One thing still outranks that. If your organization deploys a proxy variable and you add the same variable to a saved local environment, local sessions use the organization's value and not yours.